**Images and charts in Claude's PDF processing**

Claude's PDF processing in the Claude API does more than simple text extraction. It covers the text content throughout a document, and it also covers images and charts embedded in the file, which Claude can analyze and understand. A PDF that mixes written paragraphs with a photo or a chart can therefore be sent as one document content block, and the instruction can concern the visual material as well as the words.